**I put a short note after my tool results so Claude has context. It comes last, so surely that's harmless. Why the 400?**

It fails when a server tool is still waiting. The Claude Messages API can return a mixed `tool_use` response, in which a server tool such as web search hasn't run yet and your code must run its own tools first. Text or other content after your `tool_result` blocks ends Claude's turn while that server call is still unanswered, so the request fails with a 400 `invalid_request_error`.

For web search, the message includes ``was found without a corresponding `web_search_tool_result` block``, and other server tools show different names. With programmatic tool calling, where code in `code_execution` calls your tools, it includes `only tool_result blocks are allowed`. Remove the note and send only the `tool_result` blocks.